Support tickets say that replies in Hana's customer-help widget sometimes stop mid-sentence. She glues the streamed fragments together and saves the result as the final answer, and she's now sketching a diff routine to patch the gaps.

No diff is needed. In Claude Managed Agents streaming (beta header `managed-agents-2026-04-01`), the fragments are `event_delta` previews, and they are best-effort: deltas may be shed under load. Concatenating them gives a prefix of the buffered `agent.message` text, not necessarily all of it. The buffered event carries the complete content and is the record to save. Because the preview is always a prefix, reconciliation is a single replace. The Python helper `accumulate_managed_agents_event` does that swap; run one accumulator per stream connection.

```python
from anthropic.lib.sessions import accumulate_managed_agents_event

snapshot = None
with client.beta.sessions.events.stream(
    session.id, event_deltas=["agent.message"], betas=["managed-agents-2026-04-01"]
) as stream:
    for ev in stream:
        if ev.type in ("event_start", "event_delta", "agent.message"):
            snapshot = accumulate_managed_agents_event(snapshot, ev)
        elif ev.type in ("session.status_idle", "session.status_terminated"):
            break
```